Patrons of a town library chat with an assistant that can check whether a book is on the shelf. Its developer described a `check_shelf` function to Claude in the request, but the first test stalls. The reply contains no answer, only a request to look up a title.

That reply is how the Claude API handles a user-defined tool, meaning a function that the application supplies and runs itself. When Claude uses such a tool, the response contains a `tool_use` block, and the application takes over from there. It has three jobs:

1. Execute `check_shelf` with the input provided in the block.
2. Send the outcome back in a `tool_result` message.
3. Continue the conversation, so that Claude can answer the patron using the result.

The library's code had stopped before the first step. Once it queries the catalog and returns the result, the exchange carries on.